When role data for an RBAC (role-based access control) Group is temporarily unavailable, the Anthropic Terraform provider signals it with `null` instead of a list of role IDs. That differs from an empty list, and the way to distinguish the two is to retry. The attribute that behaves like this is `role_ids` on the `anthropic_rbac_group` resource, which lists the RBAC Role IDs attached to the group.